The Bug Report Response is an example reply in the `review-issue` command of Anthropic's claude-cookbooks repository. It thanks the reporter, confirms the problem (a broken link in the template) and invites a pull request (PR) with signed commits:

```
Hi @username, thanks for the detailed report!

I can confirm the link is broken. Would you be open to submitting a PR to fix this? If so, please ensure you use [signed commits](https://docs.github.com/en/authentication/managing-commit-signature-verification/signing-commits).

If you'd prefer not to submit a PR, no worries - we'll get this fixed.
```

The last line says the maintainers will handle the fix if the reporter declines.